An IT administrator automates device inventory with a mix of shell scripts and PowerShell. After turning on Claude Code's Bash sandboxing with auto-allow, she notices that Bash commands run without interruption while PowerShell commands still stop for her approval. She suspects a misconfiguration.

The configuration is fine. Bash sandboxing covers the shell commands Claude runs with the Bash, PowerShell and Monitor tools, limiting where they write files and which hosts they reach. Auto-allow, however, approves most sandboxed Bash commands with no prompt, and it leaves room for exceptions. PowerShell commands are among the sandboxed commands Claude Code can still ask about or block when auto-allow is on, and so are some commands run with the Monitor tool. She should expect occasional prompts or blocks for those tools even though the commands run inside the sandbox.